The training lead at a small design studio is planning learning sessions for her team and wants to split an AI course into meetings. She has been guessing at topics on a whiteboard, but she would rather follow a real outline.

The Claude Academy course "AI Fluency for creative work" already comes divided into seven sections, in this order:

1. Introduction
2. The Creative Lenses
3. The AI Fluency Framework
4. The Inner Loop
5. The Outer Loop
6. Putting it all together
7. Conclusion and badge

She can assign one section per meeting or group neighboring sections. The Introduction opens with the lesson "Welcome to AI Fluency for creative work", and the Conclusion and badge section holds the course quiz and the completion badge, so it suits the final session.